An organization that wants its developers' Claude Code sessions to use a 1M auto-compact window rather than the 400K default on native 1M models can set this centrally, one model version at a time. The central value takes the place of a developer's saved size for that model, though `--autocompact` and `CLAUDE_CODE_AUTO_COMPACT_WINDOW` still win over it. The admin does this in managed settings, under `modelSettings`, with entries like `"claude-opus-5-5": { "autoCompactWindow": 1000000 }`.